**Annotated Python: recording one eval attempt**

This function comes from a runner that evaluates an app built on the Claude API. The `attempt` dict, `append_jsonl` and `grade` are the runner's own constructs, not SDK features. A rep is one repeated trial of a case.

```python
def record(attempt):
    key = {"case": attempt["case"], "rep": attempt["rep"]}
    if not attempt["has_scorable_output"]:
        append_jsonl("errors.jsonl",
                     {**key, "failure_class": attempt["failure_class"]})
        return

    row = {**key, "stop_reason": attempt["stop_reason"]}
    if attempt["hit_max_tokens"]:
        row["status"] = "truncated"
    elif attempt["refused"]:
        row["refusal"] = True
    elif (attempt["stop_reason"] == "schema_enforcement_failed"
          and not attempt["app_recovered"]):
        row["schema_failure"] = True
        row["passed"] = False
    else:
        row["passed"] = grade(attempt)
    append_jsonl("results.jsonl", row)
```

The first branch makes the routing decision. An attempt without scorable output is written to the `errors.jsonl` sidecar with a failure class. Anything that produced output becomes a `results.jsonl` row, and each such row carries `stop_reason`.

A response that hit `max_tokens` is marked `status: truncated` and receives no wrong-answer grade. The report should count and show it while leaving it out of the average. Before a run, measure the longest prompt and the longest plausible correct answer against the configured context window and `max_tokens` to find cases that could be clipped.

Refusals stay in the results file because they are graded outcomes. The `refusal` flag feeds a separate metric, which keeps refusal zeros apart from capability zeros.

A `schema_enforcement_failed` stop that the app does not recover from is handled the same way: it is graded and has its own metric. The branch skips `grade` so that partial output can never pass, even when the fragment looks correct.